**`open_telemetry: false` in the Anthropic Ruby SDK**

`open_telemetry: false`, passed to `Anthropic::Client.new`, switches OpenTelemetry tracing off for the Claude API client being constructed. The same option takes a hash of settings when tracing is being configured, and the boolean `false` goes in place of that hash. The setting belongs to the single client instance that receives it.

```ruby
quiet_client = Anthropic::Client.new(open_telemetry: false)
```